Better prompt caching across users was the goal of one addition in the Claude Code release of April 9, 2026, version 2.1.98. The addition applied to print mode and took the form of a flag. Someone who runs Claude Code in print mode and wants caching to improve from one user to another would pass `--exclude-dynamic-system-prompt-sections`.